**`projectCoordinatorEnabled` is `true`, the app is new enough, and still no usable project chat. Claude Desktop on third-party (3P). What else blocks it?**

Check two other keys. If you hide Projects by setting `projectsEnabled` to `false`, project chats take no messages. If `disabledBuiltinTools` lists the name below, projects have no project chat at all:

```json
[
  "mcp__session_info__read_transcript"
]
```

That name is one of the two that turn off Claude's search and list of tasks across a user's sessions. To keep project chats, list `mcp__session_info__conversation_search` instead of it and `mcp__session_info__list_sessions`. In Claude Desktop 20.3155.0 or later, that name turns off both the search and the list of tasks; before then it turns off only the search. Project chats also need 18.57950.1 or later, with tasks running on the device.